From 36–44pt down to 8pt, the type sizes on the deal flow digest slide step down by role. The largest range goes to the bold stat numbers, followed by the bold white title at 28–32pt on the near-black header bar. Left-aligned takeaways use 12–14pt, medium-gray stat labels 10–12pt, table text 9–11pt and muted-blue link text 9–10pt. The 8pt size is for the medium-gray footer. S&P Global's funding-digest skill, in the anthropics/financial-services repository, specifies these values for the PowerPoint slide it generates.